Two to three minutes is the wait to plan for when generating a workbook, a slide deck and a PDF report in one run of chained Claude Skills, going by the example in the Claude Cookbook. The figure is an estimate for the complete sequence, not for each document. It comes from the financial applications notebook of October 15, 2025, whose three-step reporting pipeline goes from Excel analysis to a PowerPoint summary and ends with PDF documentation.